A sales manager who already uses Claude to plan her week has a client meeting in another city and needs somewhere to sleep. She would like to look for a room in the same place, without working through hotel filters one by one, and she usually stays at Accor properties.

ALL Accor covers this case. It is a plugin listed in the Claude marketplace at claude.com/marketplace/plugins/all-accor, and its stated purpose is to "Search and book Accor hotels". The listing page carries an "Add to Claude" button. The method of use is descriptive: the listing tells users to describe the experience they are looking for in the ALL Accor app using Claude. The manager would therefore write what kind of stay she wants for the trip in her own words.